Several items that each miss a vendor's minimum may still clear it when ordered together, so the total should be compared with the minimum before anything else is changed. The reason is that vendors set the threshold per shipment, in dollars or units, which makes a minimum order quantity (MOQ) almost always a limit on the entire order rather than on individual lines. Splitting a single line to reach it results in unneeded stock. This guidance is in the velocity and reorder reference of the inventory-planner skill, part of Anthropic's small-business plugin.